**Q: I'm new to pharmacology. If I ask Claude how a drug works, is there a ChEMBL tool that says whether it blocks or activates its target?**

The tool for that is `get_mechanism`, part of the ChEMBL connector for Claude. It returns manually curated mechanism of action data, which describes how a compound interacts with its biological target, for example "Cyclooxygenase inhibitor". The data carries action types such as `INHIBITOR`, `AGONIST` and `ANTAGONIST`, which address your question about blocking or activating, and it comes with supporting references. Keep the scope in mind: this mechanism data is for approved drugs.